**Decision guide: where to change the model in Claude Tag**

Claude Tag, the Slack form of Claude on Team and Enterprise plans, lets you change models at several scopes. Pick the method by how far the change should reach.

**One channel thread.** Tell Claude in the thread, in your own words. Other threads are unaffected.

```text
@Claude switch to Claude Opus 5.5 for the rest of this thread.
```

**One direct message.** The same request works in a one-to-one direct message and applies to that conversation only. In a group DM, it applies to the thread where you ask.

**All your future one-to-one direct messages.** Use the model selector on the **Home** tab of the Claude app in Slack. It appears when model selection is enabled for your organization. It sets the model for new conversations and leaves ongoing ones alone, so an ongoing conversation needs a switch request of its own.

**New threads in a channel.** Ask for a channel default by naming the channel in the request.

```text
@Claude use Sonnet for this thread, and make it the default model for this channel.
```

Claude declines the channel part if an Owner or Claude Tag admin has set **Channel member edits** to **Block** there. In that case, ask for the thread alone.

**Speed rather than a particular model.** Consider fast mode, the same fast mode as in Claude Code, once an Owner has allowed it for the organization. It gives a thread faster output at a higher cost per token, so it fits work where response time outweighs cost, such as a thread handling a live alert.